`storeconnect-controllers` is the skill in the StoreConnect Agent Skills plugin, listed in the Claude marketplace, for Liquid controller templates. These templates run server-side logic around a StoreConnect page request. The skill's coverage includes the three phases named before, after and final, the registered controller/action key rule, and action tags such as params and variables.